**A preview server that vanishes when the helper finishes**

Lucía, a QA lead, uses an agent on the TypeScript Agent SDK to review web pages. The main conversation hands work to a subagent, a helper agent that runs its own task, and that helper starts a preview server in the background. Once the helper reports back, the preview link is dead.

The cause is ownership. When a subagent running in the foreground owns a backgrounded `Bash` command, the command ends when that subagent's run ends. Claude Code marks such commands by setting `backgroundEndsWithFinalResponse` to `true` on the `BashOutput`. It omits the field when the command survives the turn, as commands started by the main conversation or by background subagents do. The field requires Claude Code v2.1.227 or later.

```typescript
import type { BashOutput } from "@anthropic-ai/claude-agent-sdk/sdk-tools";

function isShortLived(out: BashOutput) {
  return out.backgroundEndsWithFinalResponse === true;
}
```